**I'm a bench biologist and I've barely touched AI tools. I assume the AI Fluency for Scientists course is really meant for computational people with some background?**

That assumption is mistaken. AI Fluency for Scientists (beta), on Claude Academy, is written for working scientists in the life sciences, and bench scientists are included right alongside computational and clinical ones. You do not need any prior AI experience to start. The format is also easy to fit around lab work, because a single lesson runs between 2 and 7 minutes. Most of those lessons are hands-on exercises that you carry out in Claude, so you learn largely by trying things yourself.